**I catch 413 to detect when a prompt overflows the context window, but my handler never fires. Why?**

You're watching the wrong status code. On the Claude API, input that exceeds the model's context window returns 400 `invalid_request_error` with the message `prompt is too long`. The 413 `request_too_large` error is a separate one, returned when the request body exceeds the maximum size or image data is too large.

Move your overflow logic to the 400 path. Since 400 also covers malformed JSON, missing parameters and other validation failures, check for the `prompt is too long` message before treating the error as a context window overflow.